**I'm reviewing my first Binder Gauntlet report, and it says the site was picked because it's a hydrophobic patch. That's a good enough justification, isn't it?**

No. The Binder Gauntlet guide, which covers the `binder-gauntlet` skill in Anthropic's anthropics/life-sciences repository, uses that very phrase as its example of a failed justification: "A hydrophobic patch" is not a reason. In a good de novo miniprotein binder design run, the structures support the site choice. The report should name residues that exist in the deposited structure entry and say what binding there would do. The guide's example of an acceptable reason is "The face PD-1 engages in entry 4ZQK, so a binder there competes with PD-1", which ties the site to a specific entry and to a consequence of binding.